**I run Claude Code on my Max subscription. Do the privacy terms I read about computer use, like the 30-day default for deleting screenshots, describe my account too?**

No, that description wasn't written for your plan. The Anthropic Privacy Center's explanation of the personal data processed by computer use is about commercial products such as Claude for Work and the Anthropic API. Consumer products, including Claude Free, Pro and Max, are covered separately, and that includes cases where accounts on those plans use Claude Code. For your Max account, look to the consumer privacy information instead. Computer use itself, the beta feature in which Claude interprets the screen, moves a cursor, clicks and inputs text, is currently available only to commercial customers using the Anthropic API.